**Q: New to the Claude API. If Claude Fable 5.1 and the model one tier under it both get nearly everything right on my tasks, is there a reason to pay for the bigger one?**

Possibly not. That situation is called saturation: both models score near the top, so the higher tier has little room to show an advantage. Anthropic saw it on one coding subset that Claude Fable 5.1 and the model one tier below it both largely saturate. There, the lower model at its default effort matched Claude Fable 5.1 for a fraction of the cost.

That result belongs to one subset. Confirm it on your own traffic by comparing cost per completed task, and include your hardest tasks in the comparison.